One unquoted ID per line is the shape that `xargs` and `head` can consume as is, and it is what a script usually needs before it acts on a set of Claude API resources. The `ant` CLI produces that shape on its list endpoints when given `--transform id --raw-output`. Below, every agent ID from Claude Managed Agents is handed to a second command by `xargs`, an example of the CLI's goal of fitting in with ordinary shell tools.

```bash
ant beta:agents list --transform id --raw-output \
  | xargs -I{} ant beta:agents:versions list --agent-id {} --format jsonl
```